A solutions architect consulting for a manufacturer needs to sort the client's agents into two groups: those that run as a single thread and those set up to orchestrate work across several agents.

The `anthropic_beta_agents` data source in the Anthropic Terraform provider gives him a direct test. Each entry's `items.multiagent` attribute is the multiagent orchestration configuration, and it is null when the agent is single-threaded. Its two read-only nested attributes are `coordinator` and `multiagent_20261001`. Under `coordinator`, the `agents` list holds the agents the coordinator may spawn as session threads, while `multiagent_20261001` holds `advisor`, `subagents` and `workflows`.

A null check separates the two groups of Claude Managed Agents agents:

```hcl
data "anthropic_beta_agents" "all" {}

output "multiagent_names" {
  value = [
    for a in data.anthropic_beta_agents.all.items :
    a.name if a.multiagent != null
  ]
}
```